`review-translation`, a skill in the Claude marketplace plugin Translate Listings for Etsy, examines a translation of an Etsy listing that already exists. It checks for four problems: lost facts, tags over 20 characters, wrong words and unnatural phrases. The cases it is meant for include a seller pasting in a translation and a seller asking whether a translation is good.